A solar-panel installer's quoting agents run on self-hosted Claude Managed Agents in Google Kubernetes Engine (GKE). Two engineers split the sandbox migration checklist, one rewriting objects and the other updating the cluster's version record, and they plan to work in parallel.

These two jobs must run in sequence. In the move from the Agent Sandbox add-on's `v1alpha1` API to `v1beta1`, every object is re-stored first, with an empty patch on each sandbox, claim, template and warm pool:

```bash
kubectl -n "$namespace" patch "$type" "$name" --type=merge -p '{}'
```

Only when every line ends in `patched (no change)` does the second engineer patch `storedVersions` on the four custom resource definitions (CRDs), such as this one:

```bash
kubectl patch crd sandboxes.agents.x-k8s.io --subresource=status \
  --type=merge -p '{"status":{"storedVersions":["v1beta1"]}}'
```

Kubernetes doesn't check that the first job finished. After `v1alpha1` is gone, an object that was missed can be neither read nor deleted.